Sofia, a student working through the Claude Cookbook classification guide, wants fresh evaluation numbers on Claude Haiku 5.5. She opens the bundled test configuration and finds it built around five randomness settings, so swapping the model name alone will not be enough.

The configuration belongs to Promptfoo, an open-source toolkit that automates prompt testing. Both it and the checked-in `data/results.csv` were recorded with the older `claude-haiku-4-5` at five values of `temperature`, the sampling randomness parameter: 0.0, 0.2, 0.4, 0.6 and 0.8. Current Claude models no longer accept `temperature`.

To re-run the evaluation on Claude Haiku 5.5, Sofia drops the temperature lines from the configuration and compares models instead. The temperature results in the CSV apply only to that recorded `claude-haiku-4-5` run.